An assistant that checks stock levels through the developer's own function depends on the application to do the actual lookup. On the Claude API, Claude supplies the input and your code performs the call, reports what came back and keeps the conversation going. Claude's request arrives as a `tool_use` block in the response, and your answer travels back as a `tool_result` message. That division of work applies to user-defined tools. It does not apply to a server-side tool such as code execution, which needs no client-side execution at all.